Column-level PII classification is one way Anthropic's data team permissions its Claude Tag analytics agent in Slack, as described in August 2026. PII is personally identifiable information, and governed data isn't automatically PII safe. The team maintains a data catalog with column-level lineage, recording each column's origin and downstream flow. Claude scans new columns and flags likely PII candidates, a human applies the classification in the column's metadata, and lineage propagates the label to derived tables. Claude Tag's service account holds no PII clearance, so column-level access controls let it query a table while the PII columns stay unreadable.